The founder of a medical device startup sees a full set of protocol sections on her screen and wonders whether she can begin recruiting patients.

She cannot treat the document as ready. It came from Step 4 of the clinical-trial-protocol skill in Anthropic's anthropics/healthcare repository, and the example summary shown at the end of that step carries a DRAFT disclaimer stating that the protocol is preliminary. The disclaimer names five things it still requires.

A biostatistician must review and validate the sample size. A clinical expert must review all content. An Institutional Review Board (IRB) must approve it before implementation. It needs FDA Pre-Submission or IND/IDE feedback, where IND means Investigational New Drug and IDE means Investigational Device Exemption. Finally, it needs legal/compliance review. The skill's README adds that its output is not official FDA or IRB determination or approval.